While reviewing a pull request at a news publisher, Leila notices that a colleague's request for an identity provider record has a date in one of its headers. She wonders whether the line is mandatory and whether the value is a typo.

The request targets the Claude API's Get Federation Issuer endpoint, which retrieves a federation issuer (a registered external OIDC identity provider) by ID. The header is `anthropic-version`, and this endpoint accepts it as an optional string. The example request sends the value `2026-10-21`:

```bash
curl https://api.anthropic.com/v1/organizations/federation_issuers/$FEDERATION_ISSUER_ID \
    -H 'anthropic-version: 2026-10-21' \
    -H "Authorization: Bearer $ANTHROPIC_API_KEY"
```

Her colleague's value matches, so Leila leaves it. The credential is not optional: despite the variable's name, the bearer value must be an OAuth access token with the `org:admin` scope, since Admin API keys are not accepted.